`shareDataDelegates_` is the map in which the Zoom plugin's raw-data screen-share example for the Zoom Video SDK tracks its subscriptions. It holds one frame-receiving delegate for each share action, the object that represents a single share stream. An action already in the map is not subscribed again. A new delegate is stored only if `subscribe` succeeds and is deleted if the call fails.

```cpp
std::map<IZoomVideoSDKShareAction*, ShareRawDataDelegate*> shareDataDelegates_;

// after subscribe returns ret
if (ret == ZoomVideoSDKErrors_Success) {
    shareDataDelegates_[pShareAction] = delegate;
} else {
    delete delegate;
}
```